`CLAUDE_CODE_DISABLE_AGENT_PROGRESS_SUMMARIES` set to `1` stops the requests Claude Code makes to write subagents' progress summaries, short lines such as "Running auth module tests". In the API request event, those requests carry `query_source` set to `agent_summary`. Subagents carry on working without the summaries. The variable overrides `agentProgressSummaries`, so an Agent SDK app that passes `true` receives subagents' `task_progress` events with no `summary` field. Claude Code v2.1.318 or later is required.

```bash
export CLAUDE_CODE_DISABLE_AGENT_PROGRESS_SUMMARIES=1
claude
```